Sometimes code has read enough of a streamed Claude response and wants to stop it early. With the Anthropic TypeScript SDK, leaving the event loop cancels the stream. In this example, `stream` comes from `await client.messages.create(...)` called with `stream: true`, and the loop quits after the first event:

```typescript
for await (const messageStreamEvent of stream) {
  console.log(messageStreamEvent.type);
  break;
}
```

An explicit method call achieves the cancellation too, and its name is `stream.controller.abort()`.